Rosa runs IT for an engineering firm whose developers use the Claude Code desktop app. She wants nobody, human or Claude, visiting outside websites through the app's built-in Browser pane, but her web team previews its work on local dev servers all day and can't lose that.

The setting she needs is `disableBrowserExternalNavigation`. It switches off external browsing in the Browser pane for people and Claude alike, and localhost dev server previews in the Code tab continue to work.

Its scope is managed settings only, meaning the settings an organization deploys, so a developer's user, project or local file is the wrong place for it. The desktop app reads the key and the terminal CLI ignores it. Until Rosa deploys it, the key is unset and external browsing is on.

```json
{
  "disableBrowserExternalNavigation": true
}
```